The value that `client.files()` returns in the Anthropic Rust SDK is the client for the Files API, the Claude Platform feature for uploading a file and then referring to it by ID in messages. It has five methods: `upload`, `download`, `list`, `retrieve_metadata` and `delete`. No beta header is needed to call them. Of the five, `upload` sends a file and gives back an object with an `id`, while `download` fetches a file that Claude created.

```rust
let file = client.files().upload(upload).await?;
```

In this line `client` is the SDK client and `upload` is an `anthropic::Upload` built beforehand.